`requires_action` is the `stop_reason.type` value that keeps a client reading after a Claude Managed Agents session reports `session.status_idle`. An idle event with any other stop reason type ends the loop, and so does `session.status_terminated`. Those are the loop's two break conditions. In TypeScript, where `stream` comes from `client.beta.sessions.events.stream(session.id)`:

```ts
for await (const event of stream) {
  if (event.type === 'session.status_terminated') break
  if (event.type === 'session.status_idle' && event.stop_reason.type !== 'requires_action') break
}
```